Can a workspace's Sealed Safety Data sit in a bucket inside your own cloud account? Yes, and the Anthropic feature that does it is called customer-owned storage. You get it through Enterprise Frontier Safeguards (EFS). Keep two conditions in mind. EFS is a beta offering, and its availability comes under your agreement with Anthropic, for instance the Commercial Terms of Service, the Service Specific Terms, and the Internal use only terms.